The `tool_choice` values `{"type":"tool"}` and `{"type":"any"}` each trigger an `invalid_request_error` when a Claude API request sets `max_tokens: 0`, and the `output_config.format` field does the same. This matters for prompt cache pre-warms, which use `max_tokens: 0` to write the cache before real traffic starts. The restriction on `output_config` names the `format` field. The effort setting, such as `output_config={"effort": "high"}` in the Python SDK, is still sent in a pre-warm and should equal the value that real requests use.